**A sheet to scan one minute before the call**

Reps who want account context, research on the attendees and a suggested agenda ahead of a sales call can get all three from one skill in Claude Cowork. Its built-in structure has Claude read the opportunity, the transcripts and the plan, then write a sheet suited to a quick scan in the last minute before the meeting. That skill is /call-prep, which ships with the Sales plugin.